Raising `max_tokens`, the Claude API parameter that caps a response's output, appears among Anthropic's cost levers even though its saving is none. Its benefit is quality. With the cap at 64,000, up to 57 points more tasks were solved on one coding benchmark, and cost per solved task did not rise. The gain is not universal, since another benchmark showed no improvement. Latency was neutral in Anthropic's measurements.